**Q: How does MCP signal that tools or resources changed mid-session?**

There is a notification for each case. In the Model Context Protocol (MCP), a Tool List Changed Notification is sent when the available tools change. A Resource Updated Notification is sent when resources are modified. The names help keep them apart: the first concerns which tools are on offer, while the second concerns resources that have been altered.

Both are notification messages, the MCP category for one-way JSON messages that inform about an event. The receiver does not have to send a response, unlike a request such as a Read Resource Request, whose sender expects a Read Resource Result.